An unlisted model should be read as an unsupported one when deciding whether reasoning in retained turns survives a summary on a given platform. Amazon Bedrock shows why the check is made per model: the platform has the capability, while Claude Mythos 5.1, Claude Mythos 5.2 and Claude Fable 5.2 are missing from its list. The capability at issue is the append-only, thinking-preserving form of on-demand compaction, the beta `compact-2026-09-04`.